A scheduled task for a museum audio-guide app already runs under its own service account in the company's Claude Console organization. The developer wants that task to fetch token usage as well, and would rather not hand it a separate admin secret.

The legacy Usage and Cost API (`/v1/organizations/usage_report/messages` and `/v1/organizations/cost_report`) accepts a service account key or a personal key, provided the key is scoped to the organization. A Console Admin API key is therefore only one of the options.

Two points need checking. First, such a key has the permissions of its owner: a service account key has those of the service account, and a personal key has those of the user. What the task can do depends on what that account may do. Second, scope matters, because a key scoped to a single workspace doesn't work with these endpoints.